Access to models can decide whether a refused Claude API request gets a second attempt. A refusal category might lack a recommended model that you are able to use, and then the refusal stands. This possibility applies to requests in the server-side fallback beta whose `fallbacks` value is `"default"`. The next thing to try is listing models by name in `fallbacks`, provided that the model you requested has permitted fallback models.